**tinyshop: a sample codebase in the Claude Managed Agents cookbooks**

Claude Managed Agents is Anthropic's hosted runtime for stateful agents that use tools. A developer defines an agent and a sandboxed environment once, then runs them in sessions that keep files, tool state and conversation from one turn to the next. The `anthropics/claude-cookbooks` repository on GitHub holds tutorials for the runtime in its `managed_agents` folder, along with example data.

One piece of that example data is tinyshop, a sample codebase found at this path:

```
managed_agents/example_data/pr_review/tinyshop
```

tinyshop is a small shop service. It covers eight areas of a shop's work: a catalog, stock, orders, coupons, payments, shipping, emails and reports.

The service holds all of its data in memory, in `tinyshop.store.Store`. That store can be saved to JSON and loaded again. Two functions shape how the service runs. The first, `tinyshop.app.build_shop()`, wires the parts together, and the second, `tinyshop.api.handle()`, is the way in.

The requirements for the code are written down in a file of their own. `RULES.md` states the rules that the tinyshop code must keep, while the project's `README.md` gives the short overview of what the shop does and names the store and the two functions. Anyone who wants to know whether a piece of tinyshop code is acceptable has `RULES.md` to check it against.